**`redirect_uri`: exact matching and the registration limit**

Every `redirect_uri` sent in a Claude Platform OAuth (beta) request is compared with the URIs registered on the app, and it has to equal one of them exactly. Wildcards and prefixes don't match. An app can register up to 10 redirect URIs. One exception loosens the comparison: a local-development URI can be registered with an asterisk as its port.

```
http://localhost:*/callback
```

A URI registered in that form matches any port.